# growth-pulse: Questions and Answers

**Where does growth-pulse come from, and what does it do?**
It is a skill in the Small Business plugin that Anthropic keeps in the anthropics/knowledge-work-plugins repository on GitHub. It tells an SMB (small or medium business) owner whether the growth engine is actually working, drawing on channel sales trends, funnel conversion, campaign return, best and worst products, and customer sentiment from whatever is connected.

**How does it differ from business-pulse?**
The two are twins. business-pulse handles finance, and growth-pulse handles growth.

**Which requests should trigger it?**
Questions about marketing or sales performance, a campaign's payoff, lead origins, a stalling pipeline or moving products all qualify. Sample phrasings include "growth check" and "where should I put my money next month." Naming just one channel is enough.

**Why are the data pulls made in parallel?**
Fetching one tool after another creates a wait that, in the skill's words, nobody sits through twice. Claude is told to issue all connector calls as one batch, consulting `reference/data_sources.md` to match metrics with tools.

**What happens when a tool fails or is missing?**
Claude is to note the gap and move on. The stated design goal is "something useful on one connector and something excellent on six."

**How does a pulse end?**
It closes with exactly three actions for the week. Each must say what to do in terms specific enough to begin today, cite the number from the pulse that justifies it, and estimate the rough size of the opportunity or risk. The order reflects impact and not ease.

**Must there always be three?**
Honesty overrides the count. If nothing needs to change, Claude should report that, since actions manufactured every week train an owner to disregard them.